The ramp skill in Anthropic's legal-clinic plugin (repository anthropics/claude-for-legal) states its rationale in terms of turnover: "Every semester, the clinic loses its entire workforce and rebuilds from scratch." According to the skill, new students have to learn procedures, case management, filing conventions and practice-area basics before they are useful. It says this traditionally takes weeks of reading PDFs and asking the professor the same questions every semester.